Discounted Cash Flow (DCF) analysis, as the initiating-coverage skill's valuation reference describes it, values a company on the present value of the future cash flows projected for it. That reference, `valuation-methodologies.md` in the equity-research plugin of Anthropic's financial-services repository, says DCF is considered the most theoretically sound valuation method, and gives the reason: it is based on fundamental value creation.